# Decision guide: which Create Session parameter fits the need

`POST /v1/sessions` creates a Managed Agents session in the Claude API (beta). Several of its parameters shape what the agent is and what it can reach, and each answers a different need.

**Run whatever the agent's newest definition is.** Pass the agent ID as a plain string in `agent`. The session pins the latest version.

**Run a known version.** Pass `agent` as an object with both id and version specified.

**Run the agent with a different model, prompt, tool set, skill set or MCP server list, this time only.** Use an object with `type: "agent_with_overrides"` and the agent `id`, adding any of `model`, `system`, `tools`, `skills` and `mcp_servers`. An optional `version` selects a specific agent version, and the latest is used when it is omitted. The supplied values apply to the caller's use, and the saved agent is unchanged, so there is no need to edit it first.

**Give the agent material to work on.** Use `resources`, an optional array of things mounted into the session's container. Three kinds are supported: GitHub repositories, files and memory stores.

**Give the agent credentials.** Use `vault_ids`, an optional array of strings. Each one is the ID of a vault holding stored credentials that the agent can use during the session.

| Need | Parameter |
|---|---|
| Latest or fixed version | `agent` as a string, or as an object with id and version |
| One-off configuration change | `agent` with `agent_with_overrides` |
| Repositories, files, memory stores | `resources` |
| Stored credentials | `vault_ids` |